Keeping what the user said apart from what the harness adds is the rule on Claude Haiku 5.5 and Claude Sonnet 5.5 during tool use: the two never sit in one block. The user's words follow the last `tool_result` inside the `user` message. Since either placement is an append, the check that earlier history is unchanged (preserved thinking) is unaffected. Frequency matters, though, as Claude Sonnet 5.5 can ignore reminders and instructions repeated after each tool result. The harness's own text belongs after that `user` message, in a mid-conversation system message.